**Is more coming, or is the agent done?**

A release note draft on screen doesn't prove that the turn is over, since the deploy call may still be waiting for its result. When you run the Python async tools tutorial program for Claude Managed Agents (beta), judge by the final line. This code produces it and then leaves the loop:

```python
if event.stop_reason.type != "requires_action":
    print(f"Session idle: {event.stop_reason.type}")
    break
```

The turn has ended when that last line reads `Session idle: end_turn`.